Rafael runs a six-person startup that makes invoicing software. A much larger rival has just invested heavily in a new market shift, and he wonders whether he must do the same.

The competitive-brief skill in Anthropic's product-management plugin, part of the anthropics/knowledge-work-plugins repository, does not prescribe one answer for every company. It offers four responses to a significant trend: Lead (invest early), Fast follow (wait for early signals of customer demand, then move quickly), Monitor (track it and set triggers for when to act) and Ignore (decide it is not relevant and document why). According to the skill, the right response depends on four things: your competitive position, your customer base, your resources, and how fast the trend is moving.

Rafael would assess those four for his own company and pick the response that fits them.